Facing a blank planning document, Hana, a product manager at a language-learning company, needs a starting checklist of protections. Her team is opening its conversation-practice feature, built on Anthropic's API, to users under 18.

Anthropic's guidelines for organizations serving minors give four example safety measures she can start from:

- Age verification systems, so that only intended users can access the product.
- Content moderation and filtering, to block inappropriate or harmful content.
- Monitoring and reporting mechanisms, to identify and address potential issues.
- Educational resources and guidance for minors on using the product safely and responsibly.

Hana should not read these four as a complete set. The measures may include these but are not limited to them, and her company is expected to tailor its safety features to how its own learners use conversation practice.